**New to this. When I look up a Managed Agents agent on Amazon Bedrock, do I pass its name in a JSON body, or how does the API know which agent I mean?**

The agent is chosen in the URL path, by its identifier rather than its name. The Get Agent (Amazon Bedrock) endpoint of the Claude API beta has one path parameter, `agent_id`, a string that is the unique identifier of the agent to retrieve. It fills the last segment of `GET /anthropic/v1/agents/{agent_id}`.

For instance, the example agent has the `name` "My First Agent" and the `id` `agent_011CZkYpogX7uDKUyvBTophP`. To retrieve it, use the `id`:

```
GET /anthropic/v1/agents/agent_011CZkYpogX7uDKUyvBTophP
```